At the start of term, a university scheduling administrator scripts the creation of 400 Zoom sessions, all hosted under one staff member. The script paces its requests carefully, yet it stops succeeding partway through the batch.

Slower pacing will not fix this. The Zoom REST API allows 100 meeting creates or updates per user per day. The `build-zoom-rest-api-app` skill in the partner-built Zoom plugin (anthropics/knowledge-work-plugins) describes this as a hard per-user limit that is not related to rate limits, so staying under the per-second allowance does not lift it.

For bulk operations, the skill recommends distributing meeting creation across host users. Because the cap applies to each user, the administrator would need at least four hosts to create 400 meetings in one day, and updates count under the same daily figure. The skill refers to `concepts/rate-limiting-strategy.md` for more on this limit.